Plan mode, which Claude can enter by itself, changed in Claude Desktop v6.28899.2 (2026-11-19) for third-party (3P) deployments running Opus 4.6 or Sonnet 4.6 with Bedrock, Vertex AI, Foundry or a Claude apps gateway. Auto mode's safety check began deciding on shell commands instead of asking the person. Keeping the prompts required setting `autoModeEnabled` to `false`, which ends Auto mode on every model.